Skills in Anthropic's Corporate Counsel Plugin, including /diligence-issue-extraction, /material-contract-schedule and /written-consent, need to know when to say "you can handle this" versus "loop in [X]." That routing draws on one setup answer: the person or role who signs off on things like novel diligence issues, materiality threshold decisions or consent matters with director conflicts. "I decide myself" is also accepted. The answer is collected by the Part 1 escalation question in the corporate-legal `/cold-start-interview` skill in anthropics/claude-for-legal.